Skill scanning in Claude Desktop on third-party (3P), the check for malicious user-added skills and plugins, leaves existing blocks in place when it is turned off. There is a way around those blocks while it is off, though. A user who uploads a **Blocked** or **Not reviewed** skill or plugin again, or edits such a skill, can use it, because the app no longer scans it.